**Worked example: bringing a home-grown travel assistant closer to the reference**

A tour operator already runs its own booking assistant on Claude. It can search trips but cannot handle questions about existing orders, and it has no tests. The team clones Claude for commerce, the open-source blueprint for shopping and merchant agents, and installs the Claude Code plugin that comes with it.

The plugin has four commands, which together lead from nothing to a tested agent:

```
/scaffold-commerce-agent
/add-commerce-flow
/author-commerce-evals
/review-commerce-agent
```

Because an agent exists, the team skips the first one and starts with the last.

1. **`/review-commerce-agent`.** The command maps the running assistant and compares it with the reference implementation. It then converts only the parts that the team picks, so the developers decide what changes.
2. **`/add-commerce-flow`.** To cover order questions, the team adds one flow. The command copies that flow's skill, wires up the tools the skill calls, and writes the first eval cases for it. Each run adds a single flow, so another flow would mean another run.
3. **`/author-commerce-evals`.** This produces the eval suite: a runner, initial cases written against the operator's own catalog, and a replay gate for continuous integration (CI).

Midway through, a developer asks Claude Code how an itinerary should be shown as a UI component. No command is needed for that. The plugin also carries six skills that load whenever a Claude Code conversation matches them, and UI as tools is one of their subjects. The other five are the architecture, prompt caching, trust and safety, evals, and merchant operations.

The operator maintains the result itself, since the blueprint is a reference to fork and adapt rather than a supported product.